**Someone hard-killed our self-hosted Managed Agents worker mid-session, and a memory store folder is still sitting under `/mnt/memory/`. Will the next session pick it up and upload what's there?**

It won't. A killed `EnvironmentWorker` (the SDK worker that syncs memory stores for self-hosted Claude Managed Agents sessions) never reaches teardown, and any edits in that directory that had not yet synced are lost. You need to remove the leftover directory before the next session that attaches the same memory store. Otherwise the worker finds something already at the mount path and refuses the work item. For future shutdowns, wire SIGTERM to cancellation, send that signal, and allow at least 30 seconds before a hard kill.